CI jobs may sit in the queue without starting while queue age rises, or they may begin and then die partway through on memory (OOM), disk or network failures. A single class of runners may turn unhealthy while the rest work, or the cloud provider may return capacity errors because an instance type is unavailable. These four signs are how Anthropic's anthropics/oncall-kit repository describes the runner-infrastructure failure class, under Symptoms in its fictional example file `skills/triage/references/runner-infra.md`.